**Three starting points for a Cowork project**

A new project workspace in Claude Cowork can begin as a brand-new folder with instructions and files, as an import of another project, or from a folder you already have. The matching options are named "Start from scratch," "Import from project," and "Use an existing folder." All three appear after you locate Projects in the left navigation panel and click "+", or "New" when that label is shown.